Four jobs are covered when Claude works with Convex guidance: starting a new Convex app, adding Convex to an existing project, getting scaling advice, and reading the Convex runbook. Each job maps to one tool, in that order `start_convex_app`, `add_convex_to_existing_project`, `get_convex_scaling_guidance` and `get_runbook`. Together these four make up the tool set of the Convex connector listed in the Claude marketplace.